"Why did my upload contain ten characters instead of a whole report?" asks a developer working on a fleet-fuel tracker in Ruby. She had handed `client.files.upload` the text `"report.pdf"` and expected the Anthropic Ruby SDK to open the file at that location.

A plain `String` given to `client.files.upload` is uploaded as the file's contents. The SDK does not treat it as a path, so the Claude Files API received the characters of the name, and the PDF on disk was never opened or sent.

The fix is to turn the name into a `Pathname` and wrap it in `Anthropic::FilePart`, the SDK's wrapper for uploads:

```ruby
require "pathname"

file = client.files.upload(
  file: Anthropic::FilePart.new(Pathname("report.pdf"), content_type: "application/pdf")
)
```

This call carries no beta header and needs Ruby SDK 1.64.0 or later.